**Our backend is Python, the dashboard is TypeScript, and there's an old Ruby service too. Where do agents and sessions for Claude Managed Agents live on the client in each Anthropic SDK?**

For your three languages the answer is the same. In the Anthropic Python, TypeScript and Ruby SDKs, the beta Managed Agents namespaces are:

```
client.beta.agents
client.beta.sessions
```

Both sit under `beta`, as Managed Agents support in the SDKs is beta. The shared names stop at the namespace level as far as this answer goes, so check each repository for the method signatures and parameter shapes: `anthropics/anthropic-sdk-python`, `anthropics/anthropic-sdk-typescript` and `anthropics/anthropic-sdk-ruby` on GitHub.